**Must the rubric be uploaded somewhere first, or can I paste it into the request? (Claude Managed Agents, Python.)**

Either works. On the `user.define_outcome` event, which sets the result a session works toward in Claude Managed Agents (beta, header `managed-agents-2026-04-01`), the `rubric` field takes inline text or a reference to a file:

```python
# Inline: RUBRIC is a markdown string
inline_rubric = {"type": "text", "content": RUBRIC}

# File: rubric is the object returned by a Files API upload
file_rubric = {"type": "file", "file_id": rubric.id}
```

Put one of these values under the event's `"rubric"` key. Inline text needs no upload step. Uploading through the Files API lets you reuse the same rubric across sessions by passing its ID each time.